Lucas, a solutions architect, is writing up the data flow for a Claude Desktop deployment on Microsoft Foundry. Because he applied the strictest example settings, his draft says that nothing from conversations touches Anthropic's systems.

The draft needs correcting. The Locked down security profile for Claude Desktop on third-party (3P) is a set of configuration keys for air-gapped or maximally restricted environments, and under it Anthropic receives no telemetry or logs from the app. Conversation content is a separate matter. On Microsoft Foundry, the Claude models behind the inference endpoint run in an Anthropic-operated service, so conversation content still reaches Anthropic-operated infrastructure under this profile.

The same is true on the Claude API, Claude Platform on AWS, and Claude Models on Google Cloud (Anthropic managed). Lucas should record the two flows separately: app telemetry and logs stop, while conversation content on these providers does not.